**Worked example: different retention periods for chat, Cowork and Code in Claude Desktop on third-party (3P)**

Consider an organization that runs Claude Desktop on third-party (3P), meaning that the app's model inference goes through a provider the organization has configured. As of Anthropic's Sep 10, 2026 changelog entry, organizations running this deployment had access to session retention, which permanently deletes idle sessions, and the files the app stored for them, from people's devices.

Suppose the organization's admin wants idle chats gone after 30 days, idle Code sessions gone after 90 days, and Cowork sessions kept. The numbers here are illustrative choices. Because each kind of session has its own setting, the plan translates into two values and one omission:

| Setting | Admin's choice | Result |
|---|---|---|
| `chatSessionRetentionDays` | 30 | Idle chat sessions are deleted after 30 days. |
| `codeSessionRetentionDays` | 90 | Idle Code sessions are deleted after 90 days. |
| `coworkSessionRetentionDays` | Left unset | Cowork sessions are kept. |

The third row follows from the rule for missing values: sessions are kept for any kind whose setting the admin leaves unset. The 30 days given to chat do not carry over to Cowork, since one setting governs one kind of session. If the admin later wanted idle Cowork sessions deleted too, the step would be to set `coworkSessionRetentionDays` to a number of days. An admin who set none of the three would keep chat, Cowork and Code sessions alike.